The Set up single sign-on (SSO) guide contains a step named **Verify your domain(s)**. Completing it for another email domain makes the Compliance API Activity Feed record account-level activities, the ones that belong to a member's account, for members on that domain. A warning comes with it. If the parent organization requires SSO, the newly verified domain requires SSO too, for the same products. Everyone with an address on the domain must then sign in with SSO, member or not, and anyone who is not set up in the identity provider cannot sign in.